**Disconnecting Link from Claude Duet**

Link, Stripe's digital wallet, is disconnected from within Claude Duet, the research preview for Pro and Max plans in the US:

1. In Claude Duet, select your Claude Duet avatar.
2. Select payments, then choose Link.
3. Select "Disconnect."

Link is built into Claude Duet and isn't listed in the connectors directory, so both connecting and disconnecting start from the avatar.